While preparing a lecture on coding assistants, a computer science instructor wants a concrete example of how a product hands the "what should happen now?" decision to a language model.

Windsurf's Cascade, an AI coding agent, offers one, described by Anshul Ramachandran of Windsurf in Anthropic's case study. "Claude powers some of the reasoning and planning parts of Cascade," he said. He went on: "When a developer is working, Claude looks at everything that's happened in their session and figures out the best next steps, maintaining that full context throughout the conversation."

The instructor can point out two details for students. Ramachandran said "some of" the reasoning and planning parts, so he did not claim that Claude handles all of them. He also tied the planning to the whole session history, kept in context across the conversation.